**How to Finish an Update to the Zoom Plugin's Skills**

These steps follow `CONTRIBUTING.md` for the partner-built Zoom plugin, a Claude plugin for Zoom integrations in the GitHub repository anthropics/knowledge-work-plugins. They suit a change that reorganizes existing skill documents and was drafted with help from Claude or another AI assistant.

**Check the links.** If you moved or renamed a document, confirm that it still has inbound links, which are links from other files leading to it. The guide includes this check among its quality standards.

**Clear out stale text.** Remove any outdated guidance that no longer matches the current plugin structure.

**Have a person review business logic.** The guide places business logic under human review because Zoom-specific requirements and policies are involved.

**Have a person review security content.** Security practices also require human review, and the guide's reason is that they have to be verified against official guidance.

**Take open questions to the right channel.** For a question about the contribution itself, look through the existing GitHub issues first, and then open a new issue if it is still needed. For a Zoom-specific question, for feedback, or for a request to improve these agent skills, join the Zoom Developer Forum at devforum.zoom.us.

**Know the license before you submit.** Under the guide, anyone who contributes to the Zoom Developer Platform Agent Skills agrees that their contributions will be licensed under the MIT License. With that understood, submit the pull request.